A Claude Sonnet 5.5 request can receive a Claude API error saying that its effort level is unsupported "when thinking is disabled" even though the request never sent `"disabled"`. That wording covers both thinking types that turn thinking off. On Claude Sonnet 5.5, `xhigh` and `max` effort are rejected with a 400 response while thinking is off, and `high` is the ceiling. The setting that brings this limit into play on that model is `{"type": "between_tools"}`.